Two items on the **Appearance** tab of a Linked billing (beta) app in the Claude Console save differently. The homepage is stored when the developer clicks **Save changes**, whereas a logo is stored the moment it is uploaded. The logo file must be square, in PNG or JPEG format, between 256 and 2,048 pixels on a side, and 2 MB or smaller. If no logo is provided, customers are shown the app's initials.